**Can this model read that block?**

Readability and conversation match are decided by different tests in the Claude API. Take a `thinking` block written by Claude Fable 5.1 and later sent to another model. Its `signature` remembers the original conversation as well as the model that wrote it. Preserved thinking, the rule that the preceding conversation must equal the recorded one, answers only whether the history is intact. Whether the receiving model is able to read the block in the first place is settled by the separate model check.